`validate_prompts` is an optional boolean or null on the `inference_hooks_config_updated` activity in the Claude Compliance API (`GET /v1/compliance/activities`). It records whether Inference hooks validate prompts and tool calls after the change; when off, neither is sent to the organization's endpoint. On a save, it is null or absent when three conditions all hold: the save left the setting out, prompt validation is on, and the setting is not available to the organization. On the record written when the Inference hooks setting was turned on, which sets `enabled` to false, it is null or absent unless prompt validation was off or file validation was on.